A `PdfDocument` in pypdfium2, the Python binding for PDFium, can be iterated directly, so `for i, page in enumerate(pdf):` visits every page along with its index. The PDF skill reference in Anthropic's anthropics/skills repository uses this loop to render each page at `scale=1.5`, convert the bitmap with `to_pil()` and write a JPEG at quality 90. Adding 1 to the index makes the first file `page_1.jpg`.

```python
import pypdfium2 as pdfium

pdf = pdfium.PdfDocument("document.pdf")
for i, page in enumerate(pdf):
    bitmap = page.render(scale=1.5)
    img = bitmap.to_pil()
    img.save(f"page_{i+1}.jpg", "JPEG", quality=90)
```